A software vendor's internal tool should show recently active Claude Enterprise cloud sessions for five engineers. The developer asks for activity ordering plus those users and gets a 400. Removing the ordering while keeping the activity time bound fails the same way.

The Compliance API's remote session list, `GET /v1/compliance/apps/sessions/remote`, has two rules here. With `order_by=updated_at`, which sorts by latest transcript activity, `organization_ids[]` is the only other filter allowed, which rules out `user_ids[]`, `project_ids[]` and `created_at` ranges. And `updated_at.*` filters work only with `order_by=updated_at`. Breaking either rule returns a 400. A valid parameter set looks like this:

```text
order_by=updated_at
updated_at.gte=2026-12-03T08:00:00Z
organization_ids[]=91012d09-e48b-438e-a489-1bebfd8fa6f9
```

The tool can then select the five engineers in its own code by matching `user.id` on user-owned sessions. These polling requests also have a rate limit of their own, so the tool should handle 429 Too Many Requests responses.